Owen, a technical writer who uses Claude Code to maintain a documentation site, keeps hitting the same odd glitch. He has been noting each occurrence in a text file, with no idea how to get it in front of the people who make the tool.

Claude Code has a built-in command for this. At the Claude Code prompt, he types:

```
/feedback
```

The `/feedback` command reports problems directly to Anthropic from within Claude Code. It is one of the steps for issues that the troubleshooting guidance doesn't cover, alongside `/doctor` for a setup checkup and the GitHub repository for known issues. Account, billing and subscription problems take a different route: for those, Owen would contact Anthropic support instead.